Sitting at a terminal during a handover call, Ingrid is asked which credentials the team's Claude Tag Bundle currently holds. She has no script ready and wants a single command that she can paste.

A curl request to List Bundle Credentials, a beta Claude Tag organization endpoint of the Claude API, does the job. She sets `BUNDLE_ID` to the Bundle's identifier, which starts with `capp_`, makes sure `ANTHROPIC_API_KEY` holds her API key, and runs:

```bash
curl https://api.anthropic.com/v1/organizations/claude_tag/bundles/$BUNDLE_ID/credentials \
    -H 'anthropic-version: 2026-10-21' \
    -H 'anthropic-beta: experimental-claude-tag-2026-10-21' \
    -H "Authorization: Bearer $ANTHROPIC_API_KEY"
```

The key travels as a bearer token in the `Authorization` header. With no query parameters, the call returns the first page of up to 20 credentials, newest first, and no secret appears in the output.